The procedure called "Revoke an unused certificate" applies when a Claude Enterprise MCP tunnel's page lists a certificate authority (CA) that no one can account for. It is carried out with an Owner, and it begins by ruling out an old CA that some install still serves. When that check leaves the CA unexplained, the organization must also respond to a compromised MCP tunnel. This second response is needed even if the Owner has already revoked the CA.